Two situations make a tool call in Claude Managed Agents (beta) stop for your client's permission. In the first, the call runs under a policy that always asks, named `always_ask`. In the second, the server normally decides on its own but reaches no determination for this call, which happens under the policy named `auto`. Your client gives its answer by posting a `user.tool_confirmation` event that carries the call's `tool_use_id`.